Jonas leads a game studio's tools team and runs several cooperating agents through the TypeScript Claude Agent SDK. Tasks get vague names, some are closed while tests still fail, and an agent occasionally sits with nothing to do.

Three hooks, which are callbacks run on agent events, line up with these problems:

- `TaskCreated` fires when a task is created via the `TaskCreate` tool, so it can enforce task naming conventions.
- `TaskCompleted` fires when a task is marked completed, so it can require passing tests before a task closes.
- `TeammateIdle` fires when a teammate becomes idle, so it can reassign work or notify someone.

Jonas registers a callback under each event name in the `hooks` object of his `options`. All three events are TypeScript-only, and the Python SDK doesn't provide them.